Searching your SDK client for a call that pauses an agent on a self-hosted Claude Managed Agents server turns up nothing, and the same holds for the `ant` CLI. Both the pause and the unpause are raw HTTP requests sent to `$ANTHROPIC_BASE_URL`, your server's address. For the pause, that means a POST to `/v1/agents/<agent_id>/pause`. The SDK still helps afterward: in Python, `client.beta.agents.retrieve` fetches the agent so that you can read its status.